**Asking Claude Tag which doc an answer came from**

Claude Tag answers policy questions in Slack from a team's connected docs, such as those in Google Drive, Notion or Confluence. A good policy prompt asks for two things, the answer and the doc that states it:

```text
@Claude a vendor asked us to sponsor their conference. What's our sponsorship policy, and which doc says so?
```

The closing clause makes the reply checkable. With the doc named, the person who asked can open what Claude read and confirm the policy for themselves.